**Q: First time setting this up. Will Anthropic store the EFS data for us, or do we supply storage, and where does it get connected?**

You supply it. Enterprise Frontier Safeguards (EFS, beta) on Claude Models on Google Cloud (Anthropic managed) can't be used without a bucket that you own in Google Cloud Storage.

Create a new bucket that serves this one Anthropic organization and no other. The exception is an organization that already has a bucket, which can use that one for EFS.

To connect it, open the Data retention page in the Claude Console (platform.claude.com/data-controls/retention) and make sure **Organization** is selected at the top of the page. Create and test the bucket before you turn on EFS for a workspace.